The example text in Section 8.4.2 of the NIH/FDA protocol template, bundled with Anthropic's clinical-trial-protocol skill, has the investigator report unanticipated problems (UPs) to the reviewing Institutional Review Board (IRB) and to the Data Coordinating Center (DCC)/lead principal investigator (PI). The UP report includes protocol identifying information (protocol title and number, PI's name, IRB project number) and a detailed description of the event, incident, experience or outcome. It also explains the basis for determining that the event is a UP and describes any protocol changes or other corrective actions taken or proposed. The wording is a guide to customize as needed.